**`organization_installation_preference` on a Plugin**

`organization_installation_preference` is a field of the Plugin object in the Claude Plugins API (Claude Enterprise only). For an organization-owned Plugin it is the organization-wide installation setting that every member gets unless an RBAC Group they belong to holds its own. The named values are `required`, `auto_install`, `available` and `not_available`; a value the API does not yet name is returned as stored. The companion `organization_installation_preference_inherited` is true while the Plugin has no setting of its own and uses its marketplace's default. Member-owned Plugins have shares instead, so both fields are null for them.